**Q: Which setup actually won in Anthropic's cost-optimization cookbook, and is a ten-case test like theirs enough for me?**

In the Claude Cookbook guide "Cost Optimization on the Claude API" (August 2026), the bar was a 100% pass rate. The Pareto-optimal configuration, meaning the cheapest one that still met that bar, was Sonnet at medium effort with an explicit cache breakpoint on the system prompt. It cost 13x less than the unoptimized Opus High baseline. That result came from one mock claims-adjuster workload, so yours may land elsewhere.

Ten cases with two trials each is too small for a production decision. The guide recommends around fifty eval cases and at least five trials per configuration to minimize nondeterministic variance.